**`edit` success is provisional for memory files**

`edit`, like `write`, succeeds on a memory file in a self-hosted Claude Managed Agents (beta) sandbox even when the change is about to lose a conflict. A conflict exists if that file also changed in the memory store since the last sync. At the next sync `EnvironmentWorker` keeps the store's version, overwrites the local file and logs a warning. The agent receives no error. It can recover by reading the file again and re-applying its change.